Claude Desktop can host both Cowork and Claude Code, and the Compliance API labels their local sessions by product: `cowork` for one, `claude_code` for the other. Claude Code keeps the same label in a terminal or an IDE extension. The Claude Science desktop app shows up as `claude_science`, and Claude in Chrome's classic side panel and scheduled shortcuts as `claude_in_chrome`; those two are covered in beta. Claude Enterprise reviewers find these labels in the `product_surface` value that the local session endpoints return for sessions on users' machines.